Planning a bulk Claude evaluation of 250,000 prompts means at least three submissions, since each can carry no more than 100,000 requests. Large prompts may force more, because a submission also tops out at 256 MB. The answers need collecting within 29 days of the date each submission was created. These caps and that retention window belong to the Message Batches API, served at `POST /v1/messages/batches`.